Giving Claude access to specific GitHub repositories from Slack happens after setup, not during it. The grants are made on the Claude Tag admin page, at one of three levels: a single channel, a workspace, or all of Slack. Admins on Team or Enterprise plans who have finished the GitHub part of Claude Tag setup therefore still have this work ahead, because that step, Connect GitHub, goes no further than installing the Claude GitHub App.